**New to this: which authentication styles can I supply along with a secret for a Claude Tag Bundle credential?**

Look at `BetaClaudeTagBundleCredentialAuthParam` in the beta organization API. It describes how a Claude Tag Bundle credential authenticates, together with its secret, and it takes one of four types:

- `BetaClaudeTagBundleCredentialBearerAuthParam`
- `BetaClaudeTagBundleCredentialBasicAuthParam`
- `BetaClaudeTagBundleCredentialGCPServiceAccountKeyAuthParam`
- `BetaClaudeTagBundleCredentialOAuth2JWTBearerAuthParam`

Going by their names, these cover bearer, basic, GCP service account key and OAuth2 JWT bearer authentication. The set is smaller than that of `BetaClaudeTagBundleCredentialAuth`, which lists 11 types.